A meetup organizer is planning a one-day program and wants to see how a Claude developer event combined talks, practical sessions and informal help on the same day.

One example is the Code w/ Claude 2026 Tokyo agenda that included the workshop "Tool, skill, or subagent? Decomposing an agent that outgrew its prompt". It listed three kinds of scheduled sessions. The Founder stage carried talks such as "Building AI-native across industries with NTT, Mizuho and Mercari". The Builder stage carried talks such as "What happens when domain experts can finally build" by Jason Tangen of the University of Queensland. Workshop sessions were the third kind. Demos and office hours ran all day alongside them, with different rules of entry: attendees could drop by for a demo between sessions, while office hours required signing up in advance.